A brewery group charts the number of files in its Amazon S3 bucket, which it holds itself for a Claude-based inventory helper. The developer wants test objects left out of the chart and has so far filtered a single folder.

One folder is too few. For Enterprise Frontier Safeguards (EFS) on Claude Platform, the Terraform setup file grants setup probes, meaning test objects, in two places:

- The verify role's `ProbeUnderVerifyPrefix` statement covers `verify/*` and `safeguards-data/verify/*`.
- The transcripts role, with source identity `anthropic-efs-transcripts-check`, covers only `transcripts/test-setup/*`.

The filter therefore needs all three prefixes. The two grants also differ. The verify role may read its probe back with `s3:GetObject` and `s3:GetObjectVersion`. The transcripts check can only write its probe, list the versions and delete it. The published file is a review copy; the brewery runs only the file from the **Connect storage** dialog box.